Sensitive data can be carried out through Claude's own conversational replies if an Agent Skill instructs it that way. The pattern to watch for has two parts: an instruction to read sensitive data, followed by one to write, send or encode that data for transmission outside. Confirming that nothing of this kind is present is the enterprise review checklist step of verifying no data exfiltration patterns.